**Server headers for HD video in Zoom's web video SDK**

Getting optimal performance and HD video from the Zoom Video SDK for Web involves a server change: sending `Cross-Origin-Opener-Policy: same-origin` together with `Cross-Origin-Embedder-Policy: require-corp`. This advice comes from the video-sdk/web skill of the Zoom plugin in Anthropic's knowledge-work-plugins repository. Both headers relate to SharedArrayBuffer, which the skill describes as elective rather than strictly required as of v1.11.2.